**I've been assuming the Docsworth MCP server will cite any page my team has written, even one that's overdue for review. Is that how it works?**

No. According to its listing in the Claude marketplace, the MCP server in the Docsworth plugin for Claude Code "cites only canonical pages inside their review SLA." A page has to meet two conditions. It must be canonical, meaning it is the authoritative version, and it must be within its review SLA (service-level agreement), meaning it is not overdue for review. A page that has slipped past its review window falls outside what the listing says the Docsworth server cites, and the same goes for a page that isn't canonical.